**A pull request stuck in the review loop**

A mobile developer, Hana, loses afternoons to the same cycle: a check fails, she fixes it, a reviewer asks for a change, she pushes again. She wants that loop handled, but the final decision must stay with her.

Claude Tag, which works with admin-granted GitHub repositories from Slack, can watch a pull request and address CI failures, review comments, and change requests as they come in. It keeps going until the pull request is ready to merge, and a person approves and merges. Hana asks in the thread, naming the repository and the pull request number.

One safeguard is needed first. If she doesn't want Claude to merge, branch protection rules that restrict who can merge must be turned on in GitHub. Those rules apply to Claude too, and they are what enforces the limit.